**What can I actually do with Vasara in Claude? Do I need to know the case number first?**

A case number is only one way in. With Vasara, the Claude marketplace plugin for Lithuanian and EU legal research, a user can do four kinds of lookup. If the case number is known, the plugin can fetch that court decision directly. If it isn't, the user can search by topic instead. When a document is long, Vasara can pull out specific passages from it. The plugin can also check guidance issued by state authorities and municipalities, so research isn't limited to court decisions and statutes.